**Decision guide: does the Sentry CLI plugin fit the task?**

Three checks help decide whether the Sentry CLI plugin from the Claude marketplace matches a piece of work.

**Check 1: the way of working.** The plugin's skill, `sentry-cli`, is a guide to reaching Sentry from the command line with the Sentry CLI. Work done that way is the plugin's stated territory.

**Check 2: the kind of request.** Compare the expected questions with the cases that the skill's own description names. According to that description, the skill should be used when a user asks about any of these:

| Request topic | Named in the `sentry-cli` description |
|---|---|
| Viewing issues | Yes |
| Viewing events | Yes |
| Viewing projects | Yes |
| Viewing organizations | Yes |
| Making API calls | Yes |
| Authenticating with Sentry | Yes |

For example, a developer who wants to look at the projects in a Sentry organization has raised two of the named topics at once, projects and organizations.

**Check 3: the developer tier.** The marketplace shows a developer tier for this plugin, and the value is "Verified." By the listing's explanation, a plugin with that tier comes from a developer whose identity has been verified by Anthropic. Someone who wants that confirmation of identity before adding a plugin will find it on the Sentry CLI listing.